Pilots tuning hobby drones want to say "raise the tilt limit to 35" and have exactly one value change in a settings file. The app's developer strips leading spaces before showing the file to Claude, so text copied from that display can differ from what is on disk.

Small, precise edits are the job of the `str_replace` command in Claude's text editor tool, `str_replace_based_edit_tool`. Claude sends the file in `path`, the text to replace in `old_str` and its replacement in `new_str`, and the application carries out the swap.

```json
{
  "command": "str_replace",
  "path": "flight.cfg",
  "old_str": "    max_tilt = 30",
  "new_str": "    max_tilt = 35"
}
```

The catch is that `old_str` must match the file exactly, including whitespace and indentation. The developer should therefore stop stripping spaces from the contents returned for a `view` call.